Apple's App Attest service supplies the proof behind App Attest authentication for the Claude API. Every installation of an iOS or macOS app uses the service to show that it is a genuine, unmodified build of the app registered in the Claude Console. After that proof, Anthropic gives the device a short-lived access token, and usage under the token is billed to the developer's workspace. Apps do this through the Claude for Foundation Models Swift package, which is in beta.